**Q: Adding a datasource to Grafana by API. What fields, and how do I test it?**

Send `POST /api/datasources`. The body varies by `type`, so no single payload fits every kind of datasource. The grafana-api skill in Anthropic's claude-tag-plugins repository says to include these fields: `type`, `name`, `url`, `access`, `jsonData` and `secureJsonData`. The `access` field takes one of two values, `proxy` or `direct`. Testing uses a separate Grafana endpoint that addresses the datasource by its UID and checks the connection:

```
GET /api/datasources/uid/{uid}/health
```

Replace `{uid}` with the UID of the datasource whose connection you want to test.